Developers who want a long Claude agent conversation swapped for a summary do not need to write the summarizing code themselves. The Claude API does this natively: it distills the earlier turns into a summary, and the conversation proceeds from that summary in place of the original messages. Goals, decisions and major discoveries are summarized, while the exact wording and specific sequence of earlier actions are not preserved. The technique is called compaction, and the API offers it as a context edit of type `compact_20260112`, enabled together with the beta `compact-2026-01-12`.